The builder of a Claude-powered travel itinerary agent keeps rewording single lines of the prompt. The eval score wobbles slightly each time, about as much as it does when nothing changes at all.

That wobble is the eval's noise floor, and the example approach in the `/claude-api hillclimb` workflow (change the app, rerun a fixed eval, repeat) is built around it. Rounds are spent only on changes big enough to show above the noise floor, such as a rewritten section or a new rule. A reworded line does not earn a round. Early rounds also try different levers, namely tool descriptions, the system prompt and `effort`, to find where the headroom is. For the itinerary agent, that could mean rewriting the flight-search tool description in one round and changing `effort` in another, then seeing which moved the score.